**Does `fallbacks` travel with my code to other deployments?**

*Our TypeScript service uses the beta `fallbacks` parameter with `claude-fable-5-2` on the Claude API. A teammate wants the same request object reused for a Vertex AI deployment and for batch processing. Will it carry over?*

Not in either case. `fallbacks`, which re-runs a refused request on another model server-side, is rejected by the Batches API, so leave it out of batch requests. It is unavailable on Vertex AI, and also on Amazon Bedrock and Microsoft Foundry. For Claude Platform on AWS, the docs don't list it.

On those cloud platforms, use the client-side alternative: register `betaRefusalFallbackMiddleware` on the TypeScript client in place of the server-side parameter. Your Vertex AI deployment therefore needs the middleware, while direct Messages calls to the Claude API can keep `fallbacks`.